**How do dynamic workflow runs report a budget pause?**

*Tracking run state for dynamic workflows in Claude Managed Agents. What do open runs emit when the session's budget cap is reached, and can I shut them down with an interrupt at that point?*

Each run that the budget pauses gets a `workflow_run.status_idle` event. When that run resumes, it gets `workflow_run.status_running`. Those two events are the pair to map onto "paused" and "active again" in your tracker.

As for the shutdown: a `user.interrupt` sent at the cap ends no run, since the budget has already paused them. Don't mark a run as finished because you interrupted at that stage. The paused work picks up automatically once an update to the session's budget is accepted.